Two indicators for using Claude in customer support, high volume of repetitive queries and consistent brand voice, both concern how automation complements human agents. With repetitive queries, Claude handles large numbers of similar questions efficiently, which leaves people free for more complex issues. With brand voice, a developer can instruct Claude to represent the brand's tone and values consistently, whereas human agents might vary in how they communicate. Anthropic's customer support agent guide lists both.